Having corrected a mismatched audience value, a developer on a wedding photography studio's gallery-delivery agent is ready to run the Kubernetes install a second time. She assumes that uninstalling the release wipes everything the first attempt created.

One piece needs its own delete command. With MCP tunnels on Claude Platform (in research preview), the setup component runs on Helm as a pre-install hook Job named `mcp-tunnel-setup`. A failed Job is kept so its logs can be inspected, and Helm doesn't manage hook resources, which leaves the removal to you. Uninstall the release, then delete the Job, and only then retry:

```bash
helm uninstall mcp-tunnel -n mcp-tunnel
kubectl -n mcp-tunnel delete job mcp-tunnel-setup
```

If she still wants the failure details, `kubectl logs job/mcp-tunnel-setup -n mcp-tunnel` should run before the delete.